An administrator in Claude for Government who wants to control which models members see in Claude Desktop works at the level of the seat tier, the tier each member is assigned by the organization. A member's model picker draws its entries from one list on that tier, and editing the list changes which models the tier's members can use. That list is named **Allowed models**.